To hand the lab a named binding-dead mutant for each lead, the designed interface of a top binder is altered by knocking out 2–3 hotspot residues or reversing charges, and the mutant is then re-predicted. The expected result is a collapse in confidence and pose. This is not a ΔΔG scan and should not be reported as one: such a scan requires Rosetta or FoldX, and co-folding scores rarely respond to a single alanine substitution. The step is check A7 in the binder-gauntlet skill of Anthropic's anthropics/life-sciences GitHub repository.